**I've got an initialized MCP session in Python. What's left before my worker serves those tools?**

Read two environment variables, convert the tools, and run `EnvironmentWorker`, the SDK's worker for self-hosted sandboxes in Claude Managed Agents (beta). Here `mcp_session` is your open `ClientSession`:

```python
import os
from anthropic import AsyncAnthropic
from anthropic.lib.environments import EnvironmentWorker
from anthropic.lib.tools.agent_toolset import beta_agent_toolset_20260401
from anthropic.lib.tools.mcp import async_mcp_tool

environment_key = os.environ["ANTHROPIC_ENVIRONMENT_KEY"]
environment_id = os.environ["ANTHROPIC_ENVIRONMENT_ID"]

async with AsyncAnthropic(auth_token=environment_key) as client:
    listed = await mcp_session.list_tools()
    mcp_tools = [async_mcp_tool(tool, mcp_session) for tool in listed.tools]
    await EnvironmentWorker(
        client,
        environment_id=environment_id,
        environment_key=environment_key,
        workdir="/workspace",
        tools=lambda env: [*beta_agent_toolset_20260401(env), *mcp_tools],
    ).run()
```

Create `/workspace` first, because the `workdir` directory must exist before the worker starts. Keep the MCP session open for the worker's whole life, and declare the same tools on the agent as `custom` tools.